**GitHub Enterprise Server repositories in Claude Code on the web**

GitHub Enterprise Server repositories became eligible for one more list in Claude Code 2.1.334 (December 1, 2026). When you asked Claude, in a cloud session of Claude Code on the web, which repositories you could add, its list could now include them. The condition was that you had already connected your account on GitHub Enterprise Server.